**I turned on the advisor in Claude Managed Agents, and I also list one of my own agents that I named `anthropic.advisor` because it seemed descriptive. Now I get a 400. Why?**

The name collides with a reserved one. Once the `advisor` member of the `multiagent` block is enabled, Managed Agents (beta) reserves `anthropic.advisor`, and listing an agent with literally that name is rejected with a 400. The platform uses the name itself: each time the primary thread consults the advisor model for guidance, the consultation runs in a platform-spawned thread called `anthropic.advisor`. The reservation comes from having the advisor enabled. To keep both the advisor and your own agent, give your agent a different name.